**Does `pattern` have to match the whole string?**

*Hi all! Some of my fields only need to contain digits somewhere, while others are exactly five digits.*

Both styles work in Claude's structured outputs: full matching with `^...$` and partial matching. For exactly five digits:

```json
{ "type": "string", "pattern": "^\\d{5,5}$" }
```

Your toolkit is the quantifiers `*`, `+`, `?` and simple `{n,m}` cases, the character classes `[]`, `.`, `\d`, `\w` and `\s`, and groups written `(...)`. Stay with simple expressions, which work well, since complex patterns might produce 400 errors from the Claude API. JSON outputs and strict tool use (`strict: true` on tools) share these limits, and some rules differ on Claude 5.5 and earlier models.